**Q: A working group lead closed my MCP SEP, saying it's off their roadmap. Are they allowed to do that, and can I push back?**

Yes to both. SEP-2148 (MCP Contributor Ladder, created 2026-01-15) lets Working Group (WG) Leads in the Model Context Protocol project triage SEPs in their scope area. That includes closing a SEP that does not fit the WG's roadmap.

Two safeguards apply. The WG Lead must document the rationale for the closure, and you as the author may appeal to Core Maintainers. Read the documented rationale first, then address it in your appeal.

The same rules say who may sponsor a SEP: WG Leads and Maintainers can both do so. The triage authority is stated for WG Leads and limited to SEPs within their own scope.